An async tool result, on the Claude Messages API, is a two-step answer: a `tool_result` with `status: "running"` right away and the outcome later. It pays off for custom tools that take minutes, such as a build, a test run or a job on another system. For a tool that returns in seconds it is the more complicated choice, because delivering the result later usually costs another request and a response. An ordinary `tool_result` is simpler in that case.